# Hook events and statusline data added in Claude Code 2.1.76 to 2.1.80

A hook event in Claude Code marks a point in a session at which a hook fires. Between versions 2.1.76 and 2.1.80, Claude Code gained four such events and a new data field for statusline scripts.

Version 2.1.76 contributed three of the events. `PostCompact` fires once compaction has completed. `Elicitation` and `ElicitationResult` arrived with MCP elicitation support, the ability of an MCP server to ask for structured input in the middle of a task. The request appears as an interactive dialog, either as form fields or as a browser URL, and the two hooks can intercept and override the response before it is sent back. Alongside these hooks, 2.1.76 added the `/effort` slash command for setting the model effort level and the `-n` / `--name <name>` flag, which gives a session its display name at startup.

The fourth event, `StopFailure`, came in 2.1.78. It fires when a turn ends because of an API error, with a rate limit and an authentication failure as examples of such errors.

Rate limits also appear in the statusline addition. Version 2.1.80 gave statusline scripts a `rate_limits` field for displaying Claude.ai rate limit usage. The field covers two windows, one of 5 hours and one of 7 days, with the values `used_percentage` and `resets_at`. A statusline script can therefore show how much of a window has been used, while a `StopFailure` hook fires after a rate limit error has already ended the turn.